The `client-letter` skill in the legal-clinic plugin (Anthropic's anthropics/claude-for-legal repository) gives Claude a short workflow. Claude first loads `~/.claude/plugins/config/claude-for-legal/legal-clinic/CLAUDE.md`, which supplies the clinic's plain-language standards, supervision style and contact information. It then uses the skill's templates, matches the requested letter type to a template, and runs a plain-language check. The last step is to output the result with an AI-assisted label and supervision routing.